**Q: Before I quote Anthropic's "25 to 50 times" figure for mid-conversation edits, what was the test setup behind it?**

The comparison ran on the Messages API with three models: Claude Fable 5.1, Claude Opus 5.5, and Claude Sonnet 5.5. The test used a cached conversation of about 100,000 tokens that held the model's first reply together with its thinking.

Anthropic made each change both ways, once in the form that breaks the prompt cache and once in the form that keeps it. A system prompt edit cost about 25 to 50 times the same text sent as a mid-conversation system message. A top-level effort change cost 20 to 40 times the same change made in a message. Quote the figures with those models and that conversation size attached.